**Q: What does `hard_disqualifier_stopped: true` do to a quote in claude-for-manufacturing?**

That flag on the intake form means the plant cannot build the job as specified. The intake form is what the plugin's `customer-inquiry-intake` skill emits and its `quote-build` skill consumes, and the intake form contract classes this situation as a degrade rather than a block, so a quote remains possible under tight conditions.

Two conditions apply. `quote-build` quotes only on an explicit override, and it carries the disqualifying constraint onto the quote's exclusions list. In the contract's worked example the flag is false, even though that form lists a constraint violation on a milling tolerance.